**Claude Code on Team and Enterprise plans**

Claude Code is usable with a Team plan or with an Enterprise plan. The product lets a person use Claude in their terminal to write, review, and ship code, and both of these Claude plans are supported ways to use it. Team and Enterprise share one Claude Help Center article on the subject, distinct from the article that covers the Pro, Max, and Ultra plans.